A designer at a furniture-rental startup, Kofi, has waited six days for the founder to choose between two checkout layouts, while customer questions sit unanswered in a shared inbox. Anthropic's Founder's Playbook, a guide to building an AI-native startup, lists these as telltale signs that a founder has become the bottleneck at the Launch stage. Decisions that should take an hour now take a week, support requests pile up because only the founder knows the answer, and operational tasks happen only when the founder personally remembers them.

The guide notes that there is rarely a clear moment for the shift from doing the work to designing the systems that do it, so founders can miss it entirely. Its remedy is an all-out audit of everything the founder personally handles, from the tiniest task to the highest-stakes decision, to identify what can be systematized, what can be delegated and what still merits founder time.